To read what a user asked, what Claude answered, and which tools were called with what results in a session that ran in the cloud, a Claude Enterprise organization requests that session's transcript by ID. The request carries a Compliance Access Key as the `x-api-key` header, together with the header `anthropic-version: 2026-10-21`. The URL belongs to the Compliance API's remote session family: `https://api.anthropic.com/v1/compliance/apps/sessions/remote/{session_id}/messages`, called with GET.